**Q: I was under the impression that the FXMacroData plugin for Claude is only a data connection, with no skills bundled in. Have I got that right?**

No. Alongside its Fxmacrodata connector, the FXMacroData plugin in the Claude marketplace includes three skills: `fxmacrodata`, `macro-evidence` and `research-provenance`. Each has a different job. The `fxmacrodata` skill directs Claude to use FXMacroData tools for topics such as currency pairs, policy rates and release calendars. The `macro-evidence` skill researches macro releases, currency drivers, policy curves and positioning with explicit source evidence. The `research-provenance` skill preserves source, revision and publication-time evidence in macroeconomic research. The plugin also ships six slash commands.